The `ref` parameter in Anthropic's Browser Automation Demo (browser-use-demo in claude-quickstarts) targets a page element by a reference identifier instead of by pixel coordinates. According to the demo's README, this element-based targeting is reliable and replaces the need for cursor tracking. The README gives this as its reason for calling the computer use action `cursor_position`, which reports the cursor's pixel coordinate, less relevant for browser automation.